# Security Briefing: Zoom OAuth Tokens and CSRF

**Subject:** the two security measures in "Building a SaaS App with Zoom OAuth Integration", a guide from the partner-built Zoom plugin in Anthropic's knowledge-work-plugins repository.

**Where the tokens live.** The guide's architecture runs from the user's browser to the SaaS app, on to Zoom OAuth, and finally to the Zoom APIs. Each user's tokens are kept in the SaaS app's own database, so protecting stored credentials falls to the app.

**Measure one: encryption at rest.** The guide's wording is "MUST encrypt tokens at rest". Its example function uses the Node.js `crypto` module with the `aes-256-cbc` cipher, reads the key from the environment variable `CIPHER_KEY`, and returns hex output:

```javascript
const crypto = require('crypto');

function encrypt(text) {
  const cipher = crypto.createCipher('aes-256-cbc', process.env.CIPHER_KEY);
  return cipher.update(text, 'utf8', 'hex') + cipher.final('hex');
}
```

**Measure two: the state parameter.** CSRF, or cross-site request forgery, is the attack that the OAuth `state` parameter is used to prevent here. The app produces 16 random bytes encoded as hex and stores the value in the session:

```javascript
const state = crypto.randomBytes(16).toString('hex');
req.session.oauthState = state; // Verify in callback
```

Storing the value is only part of the defence. As the code comment says, the app verifies it in the OAuth callback.

**Further reading in the plugin.** Encryption is covered in `oauth/examples/user-oauth-mysql.md#token-encryption`, and the state parameter in `oauth/concepts/state-parameter.md`.